A nightly script that drives a Claude Managed Agents session has no human available when a tool call pauses for approval, and the right answer in that case is `deny`. An interactive tool, by contrast, can show the call to its operator or check it against the developer's own rule. Sending `allow` to every paused call is never correct. In PHP loops over the SDK's beta event stream, this decision sits in a developer-supplied function, written here as `approve($event)`.

```php
// Unattended run: refuse paused calls
function approve($event): bool
{
    return false;
}

$result = approve($event) ? 'allow' : 'deny';
```